# How to bring Claude Enterprise, local Claude Code and Cowork, and the API under Anthropic's BAA

Coverage under Anthropic's Business Associate Agreement (BAA) is switched on separately for different surfaces. Steps 1 to 3 belong to the organization's Primary Owner.

**1. Cover Claude Enterprise features.** Open the HIPAA-ready Claude Enterprise organization settings, go to "Data and privacy", and activate HIPAA compliance. Accept Anthropic's BAA, which you can do directly as part of activation. Until both are done, a standard Enterprise plan carries no BAA coverage.

**2. Extend coverage to the local tools.** Step 1 does not reach Claude Code (local mode) or Claude Cowork (local mode). Local mode means a session running on a member's own computer: Claude Code in the terminal, Claude Code in the Code tab of Claude Desktop, or Cowork in Claude Desktop. To have these covered, also apply the HIPAA configuration, an organization setting, to both products.

**3. Enable the first-party (1P) API for protected health information (PHI).** Sign a BAA, then ask your Anthropic contact or the Sales team to turn on PHI use. Some API features remain outside the agreement, so compare the ones you call with the full list of eligible and non-eligible features in Anthropic's Implementation Guide.

**4. Decide about Claude in Chrome.** After HIPAA is enabled, Claude in Chrome is off by default. An Owner can turn it on in Organization settings > Claude in Chrome. The feature is available to use, but data sent to third parties through it is not covered under the BAA, and administrators who enable it become responsible for ensuring that their workforce uses it in compliance with applicable legal obligations.